# Why a Claude Desktop device can drift away from Enterprise Admin Console settings

An organization can configure Claude Desktop centrally from the Enterprise Admin Console, but the console by itself can't hold a device to that configuration. The app on the device is what applies the settings, and the sign-in is stored in the application data directory that belongs to the user. Someone who signs out, deletes the app data, or sets up their own inference provider (the service that answers model requests) in the app is no longer running under the organization's settings.

A device can also end up under another organization's settings. From Claude Desktop 2.37337.0 onward, membership in any organization that uses the admin console lets a user move a device to that organization's configuration by signing in, even when a different organization manages the device. Two keys in the device's managed profile address this: `deploymentMode` prevents the move, and `forceLoginOrgUUID` permits it only for the administrator's own organization.

Three kinds of control keep working after a user has left the console's settings:

1. **Device management**, by deploying `forceLoginOrgUUID` in a machine-level managed profile.
2. **Network controls**, at the firewall or secure web gateway.
3. **The inference provider's access policies.**

The first has two effects. Claude Desktop disregards any inference provider that the user configures in the app, and standard Claude Desktop sign-in is limited to the named organization. Administrators go on managing settings in the console. Devices need Claude Desktop 2.37337.0 or later before the key is deployed, since older versions ignore the admin console once the key is set.